Reviewing a pull request for a community-garden newsletter generator, a Ruby developer sees a patch that stamps the Claude key into `x-api-key` on every outgoing request, because the hosting proxy reads only that header. The idea works, but it needs a guard.

The Anthropic Ruby SDK for Claude API version `2026-10-21` sends the key as `Authorization: Bearer <key>`. A middleware lambda passed to `Anthropic::Client.new` can move it back:

```ruby
send_x_api_key = lambda do |req, nxt|
  next nxt.call(req) unless req.headers["authorization"] == "Bearer #{api_key}"
  nxt.call(req.with(headers: {**req.headers.except("authorization"), "x-api-key" => api_key}))
end

client = Anthropic::Client.new(api_key: api_key, middleware: send_x_api_key)
```

The guard is the lambda's first line. It passes along untouched any request that isn't carrying the key, for example one redirected to another origin, where the SDK has dropped `Authorization`. `Anthropic::AWSClient` has no `middleware:` argument, so there the lambda goes with each request as `request_options: {middleware: send_x_api_key}`.